**Decision guide: stepping back from Claude with usage credits left over**

Usage credits are the purchased balance that keeps a Pro, Max, or Ultra plan working past its included limits. What happens to an unused balance depends on which action you take.

**You want to stop extra charges but keep the plan.** Disable usage credits in Settings > Usage, which you can do at any time. Afterward you have access to the plan's included usage only.

**You want to stop paying for the subscription.** Canceling does not trigger a refund of credits. The balance remains on the account, but it can be spent only while a paid plan is active.

**You want to delete the account.** Deletion forfeits whatever credits remain, and no refund follows. Spend the balance before you delete.

**Your account is moving or closing in another way.** Credits bought directly from Anthropic are refunded in four situations:

- You upgrade to Team in place.
- You move your personal account to an organization.
- You close the account with the **Start fresh** option.
- The account closes at a domain claim deadline.

Credits that have already been used are never refunded.

**You simply want the money back.** Usage credit purchases are non-refundable as a general rule. The exceptions are cases of fraud and places where local law requires a refund.